**Isn't the real key inside the container once the vault is attached?**

*I believed Claude Managed Agents exported my vaulted secret as a normal environment variable. A tool that checks for an `sk-` prefix quits immediately, with no request sent.*

The real key is never placed in the sandbox. An `environment_variable` credential appears there as an opaque placeholder, and substitution happens at egress, meaning after a request has left the sandbox on its way to one of the credential's allowed hosts.

Any client that validates the credential's format locally inspects the placeholder, not your key. A CLI that checks whether the key starts with `sk-` may therefore fail at startup. Timing is the clue: if a client rejects the credential before making any network call, local format validation against the placeholder is the reason.